**Q: Is it safe to assume every block in a Messages API response is either text or a tool call?**

No. A response is made of content blocks: one per stretch of Claude's text and one per tool call, the latter with the type `tool_use`. According to a September 2026 Claude Academy lesson written for Claude Sonnet 5 (`claude-sonnet-5`), current Claude models can also add thinking blocks alongside those two kinds. That lesson's Python code for streaming tool calls ignores the thinking blocks. Its goal is to show the chosen tool in the UI, and the tool's name comes from the `tool_use` block. Results may differ on newer models.